A consultancy's onboarding script sets up Claude in Slack for each new internal team. One night the network dropped mid-call, the script retried blindly, and the admin found two identical Bundles the next morning.

Creating a Claude Tag Bundle is the one change in the Claude Tag API that is unsafe to repeat. The API, a beta for Claude Enterprise organizations that manages Claude Tag in Slack, accepts no `Idempotency-Key` on any endpoint. A second create request therefore makes a second Bundle.

The script needs a check between the failure and the retry. When a create-Bundle request times out or comes back with a `5xx` error, wait briefly, list the organization's Bundles, and look for the one the script meant to create. Resend the request only if it is missing from the list.